# Session Threads in the Claude API Beta

In the beta reference of the Claude API, a session thread is addressed beneath the session that it belongs to. A path to one thread carries two identifiers, `session_id` and `thread_id`, and the thread's operations extend that base path with one more segment.

Two operations read a thread's events, and both use GET. List Session Thread Events lists them, and Stream Session Thread Events streams them:

```
GET /anthropic/v1/sessions/{session_id}/threads/{thread_id}/events
GET /anthropic/v1/sessions/{session_id}/threads/{thread_id}/stream
```

The streaming path ends in `/stream` directly after the thread identifier. The session-level stream is shaped differently: Stream Events for a whole session is `GET /anthropic/v1/sessions/{session_id}/events/stream`, with `events` ahead of `stream`.

Both thread operations come with the same caution about built-in tools. The result of a built-in tool call can be a `user.tool_result` event or an `agent.tool_result` event, and a client should handle both. Code that recognizes only one of the two event types can miss tool results, whether it reads them from the list or from the stream.

A third operation, Archive Session Thread, uses POST and appends `/archive` to the thread path:

```
POST /anthropic/v1/sessions/{session_id}/threads/{thread_id}/archive
```

Taken together, the final segment tells the three operations apart. A path ending in `events` lists, a path ending in `stream` streams, and a path ending in `archive` archives the thread. The first two are GET requests and the last is a POST request.